An inverted date range, an identifier set on the wrong direction, and `minAmount > maxAmount` are common reasons for a TRES Finance rollup rule to match nothing. When the preview's `subTransactionCount` is 0, Claude reports "matches 0 sub-txs as configured" and identifies which filters are responsible. The outcome is a DROP verdict when vetting candidates before creation (Mode A) and a blocking flag in a standalone review (Mode B). These instructions come from the tres-rollup-review skill in the TRES Finance plugin for Claude Code.